Yusuke Kaji, General Manager of AI for Business at Rakuten, summed up the biggest change from agents that can work for hours as "we delegate goals, not tasks." Previously, he told Anthropic in a Q&A on Claude Managed Agents, Rakuten had to break work into well-defined chunks for an agent to execute. With long-running agents, it shared the objective or end state, and the agent decided which tasks should be done. He said this let Rakuten validate more hypotheses without investing as much cost and time.